"Other LLM gateways" is Claude Code's term for gateway products, apart from Anthropic's self-hosted Claude apps gateway, that an organization runs itself. An LLM gateway takes the requests Claude Code sends and passes them on to the model provider. An existing or third-party product qualifies if it exposes at least one supported API format: Anthropic Messages, Amazon Bedrock InvokeModel, or rawPredict on Google Cloud's Agent Platform. It must also forward the required headers and body fields, because some Claude Code features stop working when those are stripped.